`kms:GenerateDataKey` and `kms:Decrypt` are the pair of permissions on the bucket's KMS key held by four IAM roles, `ingest`, `maintenance`, `transcripts` and `review`, in Enterprise Frontier Safeguards (EFS, in beta) customer-owned storage on Amazon S3. These roles are how Anthropic accesses a bucket in your own account. The other three differ. `read` has `kms:Decrypt` alone, `verify` has the pair plus `kms:DescribeKey`, and `media-erasure` can do nothing with the key.